The Python test below is an incomplete detector for pauses caused by `pause_after_compaction`, an option of beta threshold compaction (the `compact_20260112` edit that summarizes older context in the Claude Messages API).

```python
if response.stop_reason == "compaction":
    messages.append({"role": "assistant", "content": response.content})
```

When safeguards block the summary, the API pauses with stop reason `refusal`, and the condition evaluates to false. Searching the response content for a `compaction` block catches every pause, since that block is present under either stop reason.